An operations lead at a design studio has three items on his list: bill a client, note that another client has paid and update the terms of an agreement. He would like to have an AI assistant carry these out, provided it cannot bypass the limits his finance team has set. Rillet, an agentic ERP (enterprise resource planning system) listed on Claude Marketplace, supports all three. Users can create invoices, record payments and amend contracts directly through Claude, which connects directly to Rillet. The listing attaches a condition: these actions take place within existing permissions and controls. His three tasks can therefore go through Claude as long as they fall inside the permissions and controls already in place.